A freelance data analyst, Mei, works through long Claude Code sessions in which the same scripts are read again and again, and she has many skills installed. She wonders which updates cut the tokens spent on this repeated material.

Claude Code 2.1.86 made three such reductions. The Read tool moved to a compact line-number format and now deduplicates unchanged re-reads, lowering token usage. Mentioning a file with `@` costs less overhead, because the raw string content is no longer JSON-escaped. Skill descriptions in the `/skills` listing were capped at 250 characters to reduce context usage.

The same release changed the `/skills` menu to sort alphabetically for easier scanning, so Mei can find a skill by name when she opens the list.